Gusto runs Claude Code's auto mode, the setting where a classifier evaluates each agent action, as one layer of a broader defense-in-depth setup. According to Anthropic's August 7, 2026 article "Running auto mode in production," the company routes its MCP traffic through a governed proxy layer with tool guards and prompt inspection. As a result, agents work with tightly scoped permissions before auto mode ever weighs in.